A database swap for self-hosted Claude Managed Agents on Kubernetes depends on the dispatcher, sandbox pods, and servers staying down. A tool that manages the deployment can work against that by reverting your edits and bringing stopped components back. The setting responsible is automated sync, in Argo CD or a comparable tool. Disable it ahead of the shutdown, and keep it disabled until the whole installation is running and what the tool tracks agrees with what you deployed.